**Beginner question: is a "turn" the same as a message? The `-2 *` in Claude's keep-tail compaction code confuses me.**

They differ, and that difference explains the factor of two. In Anthropic's Python example for keep-tail compaction (beta, header `compact-2026-09-04`), which summarizes older turns and keeps recent ones verbatim, a turn is one `user` message plus the assistant reply to it. One turn is therefore two entries in the history list.

```python
KEEP_TURNS = 2
split = -2 * KEEP_TURNS
older, recent = history[:split], history[split:]
```

With `KEEP_TURNS = 2`, `split` is `-4`, so `recent` holds the last four messages. The slice runs right after an assistant reply has been appended, which means counting back four messages makes the kept part begin with a `user` message.